**`"drop_block"` and the advisor tool**

`"drop_block"` is the value of `prefix_mismatch_behavior` to use when an application takes the advisor tool out of an ongoing conversation. The advisor tool (type `advisor_20260301`, beta header `advisor-tool-2026-03-01`) lets an executor model consult a higher-intelligence advisor model in the Claude Messages API. Deleting it from `tools` partway through can return a 400 error when the request also carries thinking blocks from earlier turns. With `prefix_mismatch_behavior` set to `"drop_block"`, that error is avoided.